**I assume I can run /chronology in matter mode on a brand-new dispute and do the intake paperwork afterward?**

No. The `/chronology` skill in the claude-for-legal litigation plugin has a conflicts gate in `--matter` mode that it describes as unbypassable. Before building anything, Claude is told to look for the matter slug, the matter's short identifier, in this file:

```
~/.claude/plugins/config/claude-for-legal/litigation-legal/matters/_log.yaml
```

When the slug is absent, the skill instructs Claude to refuse and send you to `/litigation-legal:matter-intake`. The scripted refusal includes the line "I won't build a chronology on a matter that hasn't been intaken — the conflicts check is the gate." Intake comes first because it is the step that runs the conflicts check and writes the `_log.yaml` row that the chronology skill reads.